Sidekick is Shopify's AI assistant, which provides conversational commerce guidance to merchants on the e-commerce platform. It is powered by Claude, Anthropic's AI model. As Anthropic's "The Enterprise AI Transformation Guide for Retail" describes it, Sidekick guides new merchants through setup, helps optimize listings, and surfaces growth opportunities from business data.